**Search audit: finding stale field names before an `ant` CLI 2.0.0 rollout**

Shell scripts have no compiler to warn them. Version 2.0.0 of Anthropic's `ant` CLI sends `anthropic-version: 2026-10-21`, where earlier versions sent `2023-06-01`, and its flags and output no longer include removed parameters or old field names. The new SDK majors behave likewise in their types, and their Amazon Bedrock and Google Cloud clients send the new version too. A text search gives a starting list:

```bash
grep -rnE 'roles|group_id|\.name|summaries|actor\.email|workspace_id' scripts/
```

Triage each hit that reads a response:

- `roles` on an Admin API role-based access control (RBAC) group (create, list, retrieve, update): use `role_ids`.
- `group_id` on an RBAC group member (list, add, removal response): use `rbac_group_id`.
- `name` on an RBAC role (list, retrieve): use `display_name`.
- `summaries` in Claude Enterprise Analytics API activity summaries: use `data`.
- `actor.email` in that API's per-user usage and cost reports: use `actor.email_address`.

Hits on an API key's `workspace_id` deserve a slower read. Under `2023-06-01` the field held the ID of the key's workspace, yet it was `null` both for default-workspace keys and for organization keys. Version `2026-10-21` separates the two. Every workspace key, default included, shows the real ID at `scope.workspace_id`, while an organization key has `"scope": {"type": "organization"}` and no `workspace_id`.

A script that branched on `null` to spot the Default Workspace needs a lookup: call List Workspaces with `include_default=true`, keep the ID of the entry named `"Default"`, and compare `scope.workspace_id` against it.